Researchers in a lab are added by the person who leads it, once that person has been verified. Qualifying requires two things of the applicant: a role as principal investigator or equivalent, and a position at a research institution that is academic or nonprofit. Anthropic published these conditions on Aug 27, 2026 as the way to qualify for the Claude Team plan for scientists.